**Putting a PDF and a question in one Claude API message**

Asking Claude about a PDF through the Claude API means delivering two things together: the file and the instruction. Both fit in one user turn, because a message's `content` can be a list of blocks. Anthropic's Claude Cookbook PDF notebook orders them with the file ahead of the question, using a `document` block for the base64-encoded PDF followed by `{"type": "text", "text": prompt}`, all under `"role": "user"`. In Python:

```python
content = [
    {"type": "document", "source": {"type": "base64", "media_type": "application/pdf", "data": base64_string}},
    {"type": "text", "text": prompt}
]
messages = [{"role": "user", "content": content}]
```